Priya builds the shopping assistant for an outdoor gear retailer. Customers mention their boot size or preferred pickup store mid-chat, and she wants those details available next month without slowing down today's reply.

Anthropic's "A guide to the anatomy of effective commerce agents" (Ali Shazal and Matthew Koen, September 2, 2026) recommends writing long-term memory, meaning the facts that should survive across sessions, asynchronously. A second agent runs in a separate thread or process. At the end of each turn, or every few turns in a long session, it reads the conversation and creates, updates, or deletes facts in the store. It keeps its own working context as the session goes on.

For Priya, the shopping agent answers the customer while the background agent records the boot size. The guide says this adds nothing to the conversation's latency.